**Q: Can the marketing plugin's performance-report skill account for people who see an ad, never click it, and buy anyway? And how would I spot people getting sick of an ad?**

The skill in Anthropic's knowledge-work-plugins repository has a metric for each. View-through conversions are conversions from users who saw an ad but did not click, and they show the influence of display or awareness campaigns. Frequency, the average number of times a user sees the ad, is the skill's signal of ad fatigue risk. For search ads it also lists Quality Score, described as Google's relevance rating on a 1-10 scale, which shows how well the ad, keyword and landing page align.